Draft night is long for a fantasy football advisor built on `claude-opus-5-6`: many picks, one conversation, reasoning on each. The developer began discarding most of the old reasoning to make room and then saw fewer requests reuse the cached prompt.

This follows from how thinking block clearing (`clear_thinking_20251015`, a beta context editing strategy on the Claude API) meets prompt caching. Thinking blocks that stay in context preserve the cache, which allows cache hits and reduces input token costs. Thinking blocks that get cleared free context space, but the cache is invalidated at the point of clearing. The `keep` option picks the priority, as these two Python edits show:

```python
# Prioritize cache performance
{"type": "clear_thinking_20251015", "keep": "all"}

# Prioritize context window availability
{"type": "clear_thinking_20251015", "keep": {"type": "thinking_turns", "value": 2}}
```

Either one goes in the `edits` list of `context_management`, with `betas=["context-management-2025-06-27"]`. A draft that fits comfortably suits the first, and one that is running out of room suits the second.